**Q: MCP milestones say things like "1.5 months before release." How do I turn that into a real date?**

Check the calendar published for that cycle. SEP-3398, the Model Context Protocol release-cycle proposal accepted 2026-10-14, deliberately states every release milestone in months so the timeline is easy to compare. For example, Tier 1 SDK betas come 1.5 months before release and hard freeze begins 1 month before. Those offsets show the shape of a cycle, while each cycle's published calendar supplies the exact deadlines. The release day works the same way: it generally falls on the last Tuesday of March or September, and the release managers confirm the exact date in the calendar.